**Q: If Claude acts on an alert before I see it, how do I find out what it did and what's still unresolved?**

Read two sections of the `intent.md`, the finding document that the monitoring agent writes in Stage 6 (Maintain) of the AI-native SDLC playbook. "Action already taken" records what the agent did, and "Open questions" lists what it could not settle. In the playbook's example, a release removed a status panel's 60-second cache, and the agent wrote:

```markdown
## Action already taken
Ran the rollback-deploy runbook at 14:02. It reported version 8c41d07 live again at 14:04.
## Open questions
Who asked for live status, and is 60 seconds too slow for them?
```

The rollback-deploy runbook had been approved in advance, which is the condition for the agent to trigger any runbook.